Opening a new branch means that Hana, an IT technician at a credit union, has to create several common areas in Zoom Phone, produce activation codes for them and later look those codes up. Her script creates the areas and the codes, and she wonders whether the lookup step needs anything extra.

It does. The Zoom plugin's granular scopes reference, in the anthropics/knowledge-work-plugins repository, pairs each endpoint with an OAuth scope, the permission string an app requests. According to it, "Add a common area" and "Generate activation codes for common areas" both use `phone:write:common_area:admin` or `phone:write:common_area:master`. "List activation codes" has its own read scope:

```
phone:read:list_common_area_activation_codes:admin
phone:read:list_common_area_activation_codes:master
```

Hana's app therefore needs the common area write scope for creating and generating, and the activation codes read scope for the listing step.